**Design note: an agent on Claude's beta Messages path in C#**

*Decision.* The agent's main loop calls `client.Beta.Messages.Create` in the Anthropic C# SDK and imports `Anthropic.Models.Beta.Messages`. It depends on two features, context editing and task budgets, and both are beta.

*Context editing.* We assign a `BetaContextManagementConfig` to `ContextManagement`, holding one `BetaClearToolUses20250919Edit`. That edit accepts three settings, each optional, and we set all of them:

```csharp
ContextManagement = new BetaContextManagementConfig
{
    Edits = [new BetaClearToolUses20250919Edit
    {
        Trigger = new BetaInputTokensTrigger(30000),
        Keep = new BetaToolUsesKeep(3),
        ClearAtLeast = new BetaInputTokensClearAtLeast(5000)
    }]
},
Betas = ["context-management-2025-06-27"],
```

*Flag choice.* An early draft listed `compact-2026-01-12`, which was rejected. It pairs with `BetaCompact20260112Edit`, the compaction edit, and this design does not use compaction. The flag matching our edit type is `context-management-2025-06-27`.

*Task budget.* The budget is expressed through `BetaOutputConfig`, whose `TaskBudget` property takes `new BetaTokenTaskBudget { ... }`.

*What stays non-beta.* A separate helper makes requests that need neither feature, and it uses `client.Messages.*` with `Anthropic.Models.Messages`. Cache diagnostics is non-beta and is enabled there with `Diagnostics = new() { PreviousMessageID = ... }`. Its associated types are `CacheControlEphemeral` and `ContentBlockParam`.

*File layout.* The beta and non-beta namespaces each define a `MessageCreateParams`, and the one used must match the client path being called. We keep the agent loop and the helper in separate source files, each importing only its own namespace.